A podcast hosting service generates show notes in Ruby. Its container template always defines `ANTHROPIC_API_KEY`, even when the value is blank, while the real secret sits in `ANTHROPIC_AUTH_TOKEN`. The team found that the token was never picked up, so a startup script deletes the blank variable before the app launches.

That symptom came from earlier versions of the Claude API's Ruby SDK, where an empty `ANTHROPIC_API_KEY` hid the token and every credential source after it. The Ruby SDK release for API version `2026-10-21` treats an empty `ANTHROPIC_API_KEY` or `ANTHROPIC_AUTH_TOKEN` as unset.

When `Anthropic::Client.new` receives no credential argument, it passes over the blank key and uses the token. If both are blank, it continues to `ANTHROPIC_PROFILE`, then the workload identity federation variables, then the active profile on disk. After upgrading, the team can remove the cleanup step from the startup script.